Priya builds a support bot for a furniture shop and wants Claude to look up orders and check stock. She has pieced together ideas from scattered blog posts and would rather follow one ordered path from first call to cost control.

Claude Academy, at academy.claude.com, has a course for this called "Tool use with the Messages API". Its lessons fall into five groups: reliable calls, parallel and streamed tool calls, tools Anthropic provides, costs of tool-heavy requests, and a final quiz with next steps. Priya can open the course on Claude Academy and work through the groups in that order. She begins with getting calls right, moves on to speed and Anthropic's own tools, then reaches spending, and ends with the course quiz.